Requests for more Claude usage reach a wine importer's finance lead through a shared spreadsheet that someone fills in by hand. A developer wants a proper inbox that shows each unanswered appeal beside what the person has spent this month.

The Claude Enterprise Spend Limits API provides that queue. Filter `GET /v1/organizations/spend_limit_increase_requests` to `status[]` of `pending`, using an Enterprise Admin API key with `read:spend_limits`. The Python SDK version:

```python
client = anthropic.Anthropic()

increase_requests = client.beta.organization.spend_limits.increase_requests.list(
    status=["pending"], limit=50
)
```

Pending requests normally carry a live `spend_summary`, which holds the requester's effective spend limit and period-to-date spend, so no separate lookup is needed to decide. The inbox must still handle a `null` summary, which occurs when it could not be computed. This API is not offered to Claude Console organizations.